`traces.max_content_bytes` is a number on the `anthropic_telemetry_destination` resource of the Anthropic Terraform provider. It sets the most bytes of content that one span exported to the OpenTelemetry destination can contain, from 1 up to the API's maximum. `null` sets no bound, so only the API's maximum applies, and on create, leaving the setting out is the same as `null`. The error for a value above the maximum states the maximum.